**Trimming long user-facing replies on Claude Opus 5**

*I heard newer Claude models are concise, yet our chat widget on Claude Opus 5 overflows with text. I turned the effort setting down and the replies are often still long. What's the right lever?*

The prompt is the right lever. Claude's latest models are generally less verbose than earlier ones, but Claude Opus 5 differs from that default: its user-facing responses can run long. Reducing the effort setting does not reliably make them shorter, which matches what you saw.

Ask for conciseness explicitly. For a chat widget, you might write something like this:

```text
Keep your replies to the user concise.
```

The Claude Opus 5 prompting guide has a fuller sample instruction under "Response length and verbosity."